**Per-family model pinning variables on self-hosted runners**

The per-family pinning variables, described under "Pin model versions" for Amazon Bedrock and for Google Cloud's Agent Platform, do reach self-hosted Claude Code sessions when you set them in the runner's environment. The runner is the process that executes sessions in a self-hosted environment (public beta, Team and Enterprise plans). Their effect is limited to aliases: they decide which model a name such as `opus` resolves to. A full model ID isn't redirected by them.